**Decision guide: spotting a disclosure overlay and choosing what comes next**

This guide covers the marketing-claims-review skill, part of the product-legal plugin in Anthropic's claude-for-legal repository on GitHub. A disclosure overlay, in that skill, is a fact pattern that makes marketing copy subject to an additional disclosure regime.

**First, does the copy match an overlay?** The skill lists four patterns, and any one of them is enough:

1. It uses testimonials or reviews.
2. It is influencer content.
3. It involves "results may vary" language or atypical results.
4. It offers a free trial, auto-renewal or negative option.

**If the copy shows unrepresentative results (pattern 3),** the skill sends Claude to research whether a disclosure is required and, where one is, which form it should take.

**If the offer converts automatically (pattern 4),** the research covers two things for the auto-conversion terms: the current conspicuousness requirements and the current consent requirements.

**Once the review is finished, who decides?** The skill closes with a next-steps decision tree, built according to the `## Outputs` section of the plugin's CLAUDE.md file. The default tree has five branches:

- draft the X
- escalate
- get more facts
- watch and wait
- something else

These defaults are not binding. Claude is instructed to adapt the options to whatever this particular review produced. The division of labor is stated in one line of the skill: "The tree is the output; the lawyer picks."